A gardener who codes on weekends wants her plant-care site to answer visitors' questions. She has Python on the server and wants to know what a first call has to contain.

A basic request to the Claude Messages API sets three fields: `model` names the model, `max_tokens` limits the length of the response, and `messages` holds the conversation. With the `anthropic` Python SDK and Claude Opus 5.6:

```python
import anthropic

message = anthropic.Anthropic().messages.create(
    model="claude-opus-5-6",
    max_tokens=1024,
    messages=[{"role": "user", "content": "How often should I water a fern?"}],
)
print(message)
```

Each message has a `role` and `content`. The visitor's question is a `user` message whose `content` is a plain string here. In a request, `content` can also be an array of blocks, so both forms are valid.